**We're a small team with a shared network drive and no wish to set up a repo or web server. Can our Claude Code plugins just sit on the drive?**

They can. A directory on a shared filesystem is one of the supported places to host a Claude Code plugin marketplace, the `marketplace.json` catalog that lists your plugins. Each teammate adds it by passing the directory path to the add command in a Claude Code session:

```
/plugin marketplace add /Volumes/shared/claude-plugins
```

Swap in the path of your own directory. The requirement on the user's side is read access to that path, so check that everyone who should use the marketplace has it before you send the command around.